After a pilot with one pod, Aisha, a site reliability engineer, wants more than one copy of the proxy that her organization's Claude Code runners depend on. Changing the pod count alone would leave the manifests half adapted.

The Claude Code self-hosted Agent Proxy can run as one replica or several, and replicas can share one Agent Proxy key. Starting from the example Kubernetes manifests, Aisha makes three edits. She raises the Deployment's `replicas` field, changes the `strategy` type from `Recreate` to `RollingUpdate`, and removes `publishNotReadyAddresses` from the Service.

```yaml
spec:
  replicas: 2
  strategy:
    type: RollingUpdate
```

A session can reach any replica behind the Service or load balancer, so she gives all replicas the same interception certificate authority, listener certificate, proxy settings, secrets file, and request hook. Then she applies the manifests.